Logout in the Claude Office add-in is found under More options, and it is the first step in updating a third-party connection. When a gateway API token has expired or the IT team has issued a new URL, the user logs out and signs in again with the new credentials. The procedure is the same for all four connection types: LLM gateway, Bedrock direct, Vertex AI direct and Foundry direct. It has a cost, since logging out deletes saved Claude for Outlook conversations and writing style data.